**`POST /v1/organizations/plugins/{plugin_id}` with the current version, by pin state**

`POST /v1/organizations/plugins/{plugin_id}` in the Claude Enterprise Plugins API has an effect even when `served_version_id` matches what members already receive. The effect depends on whether the plugin is pinned (held on one version).

* **Unpinned:** the request pins it. That pin cannot be removed, and later uploads are no longer served automatically.
* **Pinned, with no version waiting:** no field changes, no event is recorded, and the version's content scan is not checked. The pin is still marked as set through the API, a state that no field reveals.